**Q: For really hard exam-style questions, max effort on Fable 5.1 must be worth the extra spend, right?**

Not in the case Anthropic measured. On Humanity's Last Exam without tools, Claude Fable 5.1 scored about 53% at low effort for about $0.30 per question and about 61% at max effort for about $2.23. Effort, the setting that tells Claude how hard to work, clearly mattered over the whole range, but the curve flattened at the top. The last step up to max effort added about half a point for 46% more cost. Anthropic said that gain fell inside the benchmark's run-to-run noise, so the final step meant paying more for no measurable improvement.